**From HTTP request to endpoint name in project tagging**

Two paths in the Claude Admin API's beta project tag feature accept both `GET` and `POST`. On `/projects/{claude_project_id}/tags`, a `GET` is Get Project Tags and a `POST` is Update Project Tags. On `/project_tag_keys/{project_tag_key_id}/values`, a `GET` is List Project Tag Values and a `POST` is Add Project Tag Value. The remaining two endpoints only read: `GET /project_tag_keys` is List Project Tag Keys, and `GET /project_tag_keys/{project_tag_key_id}` is Get Project Tag Key. All six follow the prefix `https://api.anthropic.com/v1/organizations/apps`.